An agent that answers slow custom tool calls with `status: "running"` on the Messages API also needs a tool for the moments when the model has nothing to do or say until a result arrives. Unlike a custom tool, this one is declared without a description or an input schema. One short object, added to the same `tools` array as the application's own tools, is the whole declaration:

```json
{ "type": "wait_20261101", "name": "wait" }
```

That is the wait tool of async tools, which Claude Opus 4.8 and newer models support with no beta header of its own.